**Support playbook: replies for customers linking their Claude organization**

These replies are for the support team of a product that uses Linked billing, the Claude Platform OAuth beta feature that bills Claude API requests to a customer's own Claude organization. Endpoints and behavior can change during the beta.

*"Where do I connect my Claude organization?"*
Point the customer to the screen where they manage billing or integrations, which is where the **Link your Claude organization** button belongs. Its HTML, colors and logo are supplied ready to copy. A click goes to our back end first, and the back end starts the approval with `auth.claude.com`.

*"The organization I want isn't in the list."*
Ask which Claude account they signed in with. The approval page lists only the organizations of the signed-in account, so an organization that belongs to a different account won't be offered.

*"Which of our organizations will be charged?"*
The one the customer selects. They sign in to Claude if they aren't signed in already, pick an organization and approve, and that organization pays.

*"I saved the approval link yesterday and it no longer works."*
The link contains a `request_uri`, a reference that our back end receives when it sends the approval's details to `auth.claude.com` in a pushed authorization request. A `request_uri` can be used once and lasts 10 minutes. Ask the customer to click the button again, because the back end sends a new pushed authorization request for every click.

*"Why am I being asked for a spend cap?"*
The app isn't live yet. Until it is, whoever approves has to set a spend cap for the app as well as choose the organization and approve.